Amara runs a nightly agent that triages support tickets, and she wants one line in the morning log saying roughly what the run cost. She assumed she would have to collect tokens from every message and price them herself.

The Claude Agent SDK makes that unnecessary. Its agent loop ends with a result message, typed `SDKResultMessage` in TypeScript and `ResultMessage` in Python, which includes `total_cost_usd`. Anyone who needs only the estimated total can ignore per-step usage and read the last nonzero value, since a call can emit more than one result. In Python:

```python
last_cost = None

# run for each ResultMessage
if message.total_cost_usd:
    last_cost = message.total_cost_usd
```

The figure is a client-side estimate for development insight and approximate budgeting. If Amara's run resumes a session, the value also includes that session's earlier spend.